Every time Leila tests her Claude Code plugin by hand, its skill files a real ticket in the support team's tracker, and she deletes the tickets afterward.

`claude plugin eval` (Claude Code v2.1.269 or later) can evaluate a plugin whose skills call MCP tools with no real service behind them. Leila writes a mock: one Markdown file per tool, whose body is what the tool returns to Claude. For the whole suite, the path is:

```
evals/mocks/<server>/<tool>.md
```

`<server>` is the server's name in her plugin's MCP configuration. With a server named `tracker` and a tool named `create_issue`, the file is `evals/mocks/tracker/create_issue.md`. When an answer should apply to one test case only, she places the mock under that case's own `mocks/` directory instead.